**Q: I swapped a current Claude model into our app, kept the old prompt so the test would be fair, and cost went up. How is that possible?**

Holding a dated prompt constant can bias the test. In migrations from an older Claude model to a current one, the newer model follows legacy scaffolding more literally. Scaffolding here means the instructions and structure that were written into the prompt for the older model. A model swap judged under such a prompt can rank the models in the wrong order, and it can even add cost. Audit the prompt, check your request parameters against the current Claude API, and rerun the comparison. The prompt cache is also per-model, so re-verify cache health after the swap.